The thinking support of Claude Opus 4.6 is summarized as "Adaptive (extended deprecated)." The first part refers to adaptive thinking, where Claude Opus 4.6 chooses for itself how much to think and the effort parameter steers that choice. The part in parentheses warns that extended thinking, the manual `budget_tokens` mode found on earlier models, is deprecated on this model.